# Decision Guide: Does a Task Fit the AppFolio Realm-X Connector?

An AppFolio user who is weighing whether to run a task through AppFolio Realm-X, a connector in the Claude marketplace, can check the task against what the connector's listing describes.

**Is the task about understanding or presenting data?** The listing names deep data analysis as something Claude can do through the connector, along with creating reports and presentations.

**Does the task call for a workflow?** Building complex workflows and triggering them are both on the listing. The workflows themselves run in AppFolio.

**Does the task require an action in AppFolio?** Four areas are named in which Claude can drive actions: leasing, maintenance, accounting, and communications. A task in one of these areas matches the listing's description.

**What do the user's permissions allow?** This question applies whichever kind of task is chosen. The listing says that a user's AppFolio user permissions securely govern all activity, so those permissions apply to analysis, workflows, and actions alike.

**Is there a separate tool to look for?** The listing shows no tool dedicated to reports, workflows, or any of the four action areas. Its tool list has a single entry, `chat`. A reader checking whether a task fits should therefore compare it with the listing's description of capabilities, since the one tool name does not distinguish among kinds of work.